**True or false: adaptive thinking, tools and effort on the Claude API**

Thinking is the reasoning that Claude does while handling a request, and thinking blocks are where an application reads it. Decide on each statement before reading the verdict.

**1. "A tool-using Claude agent can reason only once, before its first tool call."**
False. Thinking lets an agent reason between its tool calls. Anthropic shows this with a small inventory agent in "Build an agent that thinks across tool calls".

**2. "Handling thinking blocks matters only when Claude makes several tool calls."**
False. An application that pairs adaptive thinking with tool use must pass the thinking blocks back correctly, and that applies to a lone tool call just as it does to several.

**3. "The tokens spent on reasoning can be counted."**
True. Reasoning under adaptive thinking takes tokens, and a developer on the Claude API is able to count how many. The cookbook recipe "Work with thinking blocks" includes this step.

**4. "Anthropic's effort comparison writes a new prompt for each effort level."**
False. The example "Comparing effort levels" uses one prompt and sends it at every effort level.

**5. "That comparison is made on tokens and time."**
True. Those are the two quantities that the example sets side by side across the levels.